**`/batch` in Claude Code**

`/batch` is the Claude Code command for large migrations. It begins by interviewing the user about the migration. After that it fans the work out to as many worktree agents as the job needs, whether dozens, hundreds or more. Each agent works in isolation, tests its own changes and creates a PR independently.

```
> /batch migrate src/ from JavaScript to TypeScript
```